`cache_control`, the Claude API marker that sets a prompt cache breakpoint, should be left off prompts that change from the beginning on every request. Caching is a prefix match, so if the first 1K tokens differ each time, no later request can reuse what was stored. The marker shown here would then pay the cache-write premium and produce zero reads.

```json
"cache_control": {"type": "ephemeral"}
```